An IT administrator at a logistics firm manages Claude Code settings for her developers. One of them reports that a mod Claude wrote during his session turned on without any question, even though she had set managed restrictions. She wants to know whether that is expected.

It is, as of Claude Code 2.1.321. That release changed mods that Claude writes so that they turn on without asking in auto mode and bypass mode. This holds even when managed settings contain `allowUnsandboxedCommands: false` or `allowManagedDomainsOnly`; neither setting brings the question back. In `dontAsk` mode the outcome differs: mods that Claude writes do not load. The mode a session runs in is what she checks. Her developer was in auto mode, so the mod turned on, while a colleague in `dontAsk` mode would not have it loaded.